Anthropic-managed Skills are pre-built Claude Skills that Anthropic maintains. A Skill is a package of instructions, executable code and resources that gives Claude a specialized capability, and the Anthropic-managed examples are `xlsx`, `pptx`, `pdf` and `docx`. They form one of two Skill types; the other is custom Skills, which users define for their own workflows.